Metadata comes first in a streamed Claude API response, and a completion signal comes last. Each of these is sent exactly one time: the opening metadata as `message_start`, the closing signal as `message_stop`. Updates that apply to the entire message, including why it stopped (`stop_reason`) and how many tokens were used (usage), have an event type of their own, named `message_delta`. Together, these make up the three message-level events of the stream.